# Reconciling Security posture attestations in the Claude Compliance API

The Claude Compliance API reports on an organization's Security posture through two channels. The Security posture endpoint returns current results for each security control. The Activity Feed delivers activities, including attestation activities, which many teams store in a security information and event management (SIEM) system.

Neither channel is complete. Activities can reach the feed late, and the endpoint has no history to consult, so a change can be visible in one place and absent from the other. The feed also leaves some changes unrecorded. An attestation may predate the first activity the feed holds for its control, and occasionally a change produces no activity whatsoever. Comparing the two once a day exposes what the SIEM store is missing. A team that only reports current results can skip the comparison.

Because the check reads both channels, its Compliance Access Key must cover the organization and carry permission for each. The scope `read:compliance_org_data` opens the endpoint and `read:compliance_activities` opens the Activity Feed. The single scope `read:org_audit` serves for both.

A run begins once the day's re-read of the Activity Feed has finished, so that late activities are already in the store. It obtains the `uuid` of every linked organization from List organizations and calls the endpoint once per organization. After the set-aside rules remove what cannot be compared, the remaining stored attestation activities are grouped by control, and the newest by `created_at` represents each group. A control therefore has one activity or none. That activity and the control's entry in the response fit exactly one row of a decision table, and the row gives one of three verdicts: Match, Expected, or Look into.